**The prefix check and content edited after sending**

The prefix check is how the Claude API verifies, on models with preserved thinking, that what came before a thinking block is unchanged. A tool result or image counts once it has been sent. If application code later clears it, shortens it, or re-encodes it, the thinking that follows becomes invalid, and the request fails the check and can get a 400 error. Any size reduction therefore belongs before the first send: truncate a long tool result or downscale an image at the moment it is produced, then keep sending that same version.